A QA tester has a web dashboard that reacts to the middle mouse button, and she needs her automated agent to press that button instead of the left one. The browser toolset of the Claude Messages API has an action for this, `middle_click`. It middle-clicks either at a viewport coordinate or on an element by reference.

A viewport coordinate is a point measured in pixels from the left and top edges of the browser viewport, the same frame as a full-viewport screenshot. An element reference, such as "ref_7", comes from a prior `read_page` or `find` result; it is scoped to the tab that produced it and becomes stale after navigation or a major re-render.

The call appears as a `BrowserMiddleClickToolUseBlock` with `name: "middle_click"` and `toolset_name: "browser"`, and its `input` is a `BrowserMiddleClickInput`.